**How to budget a legal summarization project on your own documents**

Published cost figures for Claude describe someone else's agreements. The length of a summary depends on the document and shifts from one run to the next, so your spending may land elsewhere. A small trial gives a number grounded in your files.

1. **Prepare a few representative documents.** Extract the text from each PDF and clean it. Anthropic's example strips out page numbers and surplus whitespace.
2. **Choose the models to test.** Claude Opus 5.6 (`claude-opus-5-6`) is the recommended first choice, since accuracy is required in legal summaries. Add a smaller model such as Claude Haiku 5.5 if document size or volume makes cost a worry.
3. **Find the price tier if you test Claude Haiku 5.5.** Use token counting, which reports how many tokens a prompt contains, with the model set to `claude-haiku-5-5`. A result above 100,000 tokens means the higher long-prompt prices apply to that document.
4. **Summarize the sample.** Record the input and output token counts of every response.
5. **Price each response.** Multiply its token counts by the rates for the model that produced it.
6. **Scale up.** Average the per-document costs, then multiply by your total document count.

For example, if five trial leases are meant to stand in for an archive of 2,000, add the five costs, divide by five, and multiply the result by 2,000.